For a bird song transcription archive, a Python developer wants an agent that labels large collections of field notes through a background program and never delegates tasks to individual helpers itself. Claude Managed Agents (beta, header `managed-agents-2026-04-01`) calls that background program a dynamic workflow. Passing `multiagent={"type": "multiagent_20261001", "workflows": {"type": "enabled"}}` to `client.beta.agents.create(...)` turns it on, but delegating to subagents is also on by default with this type. Disabling `subagents` leaves dynamic workflows only:

```python
agent = client.beta.agents.create(
    name="Field Note Labeler",
    model="claude-opus-5-6",
    tools=[{"type": "agent_toolset_20260401"}],
    multiagent={
        "type": "multiagent_20261001",
        "workflows": {"type": "enabled"},
        "subagents": {"type": "disabled"},
    },
)
```

On Amazon Bedrock this definition can't be used, since `multiagent` there takes only the `coordinator` type.